**Q: I've added the MCP crate to my Rust weather server, but what else belongs in `Cargo.toml`? Could someone show me the whole file with versions?**

Alongside `rmcp`, the Rust SDK for the Model Context Protocol (MCP), the weather server tutorial sets the 2024 edition and adds five more crates: `tokio` 1.53 with `full`, `reqwest` 0.13 with `json`, `serde` 1.0 with `derive`, `serde_json` 1.0 and `anyhow` 1.0. The complete file reads:

```toml
[package]
name = "weather"
version = "0.1.0"
edition = "2024"

[dependencies]
rmcp = { version = "3.4", features = ["server", "macros", "transport-io"] }
tokio = { version = "1.53", features = ["full"] }
reqwest = { version = "0.13", features = ["json"] }
serde = { version = "1.0", features = ["derive"] }
serde_json = "1.0"
anyhow = "1.0"
```

Building this project requires Rust 1.88 or higher, which is the minimum version `rmcp` declares.